A new team needs its own workspace on Claude Platform on AWS, and nobody wants to write code for it. The AWS Console can create it, and later update or archive it; the Claude Console can too, for a user with the Admin role. For automation, use the workspace routes under `/v1/organizations/workspaces`. They form one of only four Admin API groups available on this platform, alongside external keys, telemetry destinations, and the Usage and Cost Analytics API.